Suppose two Claude Code instances are running side by side on separate tasks, and a change made in the first one affects the work of the second. Claude can tell the second instance by messaging it. What arrives is just the words Claude wrote, without the sender's conversation history and without any files. This is how messages between parallel sessions behave in Claude Code.